**How to run the first steps of an NDA triage with the triage-nda skill**

The triage-nda skill belongs to the Legal plugin in Anthropic's GitHub repository anthropics/knowledge-work-plugins. It screens non-disclosure agreements (NDAs) in a fixed order, and these steps cover the start of that workflow.

1. **Provide the NDA.** Upload it as a PDF, DOCX or other document, share a URL to it in a document system, or paste its text. If you give nothing, Claude is instructed to ask you for the agreement.

2. **Put your screening criteria in local settings.** Claude looks for an NDA playbook in local settings such as `legal.local.md`. The playbook should state your mutual vs. unilateral requirements, acceptable term lengths, required carveouts (the exclusions from confidentiality), prohibited provisions and any organization-specific requirements.

3. **Expect defaults if there is no playbook.** Claude then proceeds with market-standard defaults and says clearly that it is using them. Among them: obligations must be mutual unless your organization is only disclosing; the term is 2-3 years, up to 5 years for trade secrets; non-solicitation and non-compete provisions are not accepted; there should be no residuals clause, or only a narrowly scoped one; and governing law should sit in a reasonable commercial jurisdiction.

4. **Read the structure check first.** The quick screen opens by naming the NDA's type: mutual, unilateral (disclosing party) or unilateral (receiving party). It asks whether that type suits the business relationship, for example mutual for exploratory discussions and unilateral for one-way disclosures. It also confirms that the document is a standalone agreement and not a confidentiality section inside a larger commercial agreement.